**`storage_changed_concurrently`**

`storage_changed_concurrently` is an HTTP 409 error code returned by the Claude API's beta Update Workspace endpoint (`POST /v1/organizations/workspaces/{workspace_id}`). It means that another request changed the storage setting while this request was running. As a result, the request that received the error left the setting as it is. To recover, read the Workspace, then send the request again if the change is still wanted.